**Briefing: the CorralData connector for Claude**

CorralData appears in the Claude marketplace as a connector, an add-on that links Claude to an outside service. Once connected, Claude can query a user's data, build dashboards, and manage boards and data apps, and the user does not have to leave the conversation for any of it.

*The platform.* The marketplace listing describes CorralData as "a HIPAA-compliant AI analytics platform." HIPAA is the United States law on the privacy of health information, and the compliance statement is the listing's own claim. By the same account, CorralData unifies 600+ data sources into a single source of truth. Five kinds are named as examples: EMRs (electronic medical record systems), CRMs (customer relationship management systems), ad platforms, POS (point-of-sale systems) and billing systems.

*The access Claude gains.* The connection works in both directions, since Claude can read CorralData boards, datasets and widgets and can also write to them. Three kinds of work are spelled out:

- running and validating SQL, the query language used for databases;
- building and updating dashboards and data apps;
- managing filters and schemas, a schema being the way tables are organized in a database.

*How requests are made.* All of this work goes through natural language via AskCorral, so a user states the request in ordinary words. A person could, for instance, ask in a sentence for a dashboard to be updated, and the connector gives Claude the write access that such a change requires.